**`--stored-auth-only` (MCP Inspector CLI)**

`--stored-auth-only` makes a run of the Model Context Protocol (MCP) Inspector CLI fully non-interactive for authorization. With it, the CLI never begins interactive OAuth, never begins a step-up authorization, and never opens a browser on its own. If the shared store holds tokens, the run uses them. If it holds none, the run fails immediately with the error code `auth_required`. This is the flag meant for CI.

```bash
mcp-inspector --cli --config ./ci-servers.json --server my-server \
  --stored-auth-only --method tools/list --format json
```